**Claude Sonnet 5 keeps getting column totals wrong when my table sits in the prompt. Do I need better instructions?**

Change how the data reaches the model first. When Claude has to compute over a table, upload the file with the Files API and let Claude query it with code execution instead of pasting the rows in. Anthropic tested both approaches on Claude Sonnet 5 with 25 aggregate questions over a CSV. Pasted into the prompt, the table produced 7 correct answers out of 25 at a cost of $5.01. Uploaded and queried through code execution, it produced 25 out of 25 for $0.40. Neither approach used prompt caching.